**Do and don't: accepting connections that Anthropic opens to your systems**

Anthropic services such as MCP connectors reach customer systems from fixed outbound IP addresses, "outbound" being named from Anthropic's side. The guidance below concerns the receiving end.

**Do first check whether you filter at all.** When neither a firewall nor an IP allowlist restricts connections from Anthropic services, there is nothing to configure.

**Do allow both IPv4 ranges if you filter.**

```text
160.79.104.0/21
153.61.208.0/20
```

**Don't stop at the first line.** `153.61.208.0/21` and `153.61.216.0/21` sit inside the `/20`, and `160.79.104.0/21` covers neither of them.

**Do expect either of two sources for certain integrations.** Identity federation, encryption key services, OpenTelemetry trace deliveries and Claude Tag's connected services can each come from `160.79.104.0/21` or `153.61.216.0/21`.

**Don't carry the trace rule over to Claude Platform on AWS.** There, OpenTelemetry trace deliveries use other addresses, which can change.

**Don't treat the address as an identity.** The outbound ranges are common to every Anthropic customer. A request from them has come through Anthropic, but the sender remains unknown, so pair the allowlist with another access control.

**Don't pin a TLS fingerprint.** A JA3 or JA4 value observed today can differ after any software update on Anthropic's side.

**Do look up Claude's hosted browser separately.** Its addresses appear under `Claude-Agent` at claude.com/.well-known/sail. Because they can change over time, a copy pasted into a rule once may go out of date.